**Worked example: tightening a draft spec for SSO login**

Suppose a product manager has drafted a spec for single sign-on (SSO) login and checks it against the write-spec skill in Anthropic's product-management plugin. Four parts of the draft need changes.

**A vague criterion.** Among the draft's acceptance criteria, the testable statements of expected behavior, one reads "SSO login is intuitive." The skill lists "intuitive", "fast" and "user-friendly" as ambiguous words to avoid and says to define concretely what they mean. Its own Given/When/Then example shows a concrete alternative:

- Given the admin has configured SSO for their organization
- When a team member visits the login page
- Then they are automatically redirected to the organization's SSO provider

**Missing cases.** That criterion covers the happy path, the flow in which everything succeeds. The skill also calls for error cases and edge cases, so the manager adds a line from its checklist example: "Failed SSO attempts show a clear error message". Negative test cases belong in the set as well, so the manager also writes down what should NOT happen during login.

**A vague metric.** The draft's success metric is "improve user experience", which is the skill's own example of vagueness. Metrics should be specific and measurable, and the skill's sample of a specific target is "50% adoption within 30 days".

**A question that is already answered.** The draft's open questions ask which users the feature serves, although the problem statement names them. The manager deletes the item, because the skill says that open questions should be genuinely open and should exclude anything answerable from context.